**Required headers for `/v1/vaults` endpoints**

`/v1/vaults` endpoints in Claude Managed Agents (beta), including the credential endpoints nested under a vault, need three things on a raw HTTP request. These are the beta header `anthropic-beta: managed-agents-2026-04-01`, an `anthropic-version` header (for example `2026-10-21`), and an API key sent either in `x-api-key` or as `Authorization: Bearer <key>`.

```
GET /v1/vaults
anthropic-beta: managed-agents-2026-04-01
anthropic-version: 2026-10-21
Authorization: Bearer <key>
```

SDK calls under `client.beta.vaults.*` have the beta header added automatically.